Before asking Claude to log a bug from his team's Slack channel, a QA engineer named Dele wants to know whether Claude can even reach the team's issue tracker from there. His plan was to message several coworkers and hope that one of them remembered the setup.

Claude Tag can answer this itself. Dele posts this message in the channel:

```text
@Claude what can you access from this channel?
```

That question checks which connections the channel has. For filing tickets, the relevant one is an issue-tracking connection such as Linear, Jira or Asana. If the channel lacks it, an admin can add the missing connection, so Dele's next step would be to ask one. Drafting a document from the discussion is possible either way, because Claude Tag can work on Slack content alone.